An engineer remembers watching Claude Code write half an answer before hitting cancel. The company's review portal shows her question followed by an empty reply, and she files a bug against the portal's developer for losing text.

The portal lost nothing. It reads the Claude Compliance API's local session messages endpoint, which serves Claude Enterprise organizations transcripts of sessions on users' machines. When the client closes the connection or cancels the request before the response completes, that response is not captured. Partial output already streamed to the client is not included either.

The turn still appears, with an empty `content` array, `provenance.type` of `content_unavailable` and `provenance.reason` of `client_aborted`. This reason applies only to assistant-role turns. The portal can check for it and print a note such as "Response canceled or disconnected before completion" in place of the blank bubble.